**Walk me through it: Acme misbehaves, Globex doesn't. What happens to Globex?** Both companies reach Claude through my platform and my one organization.

**Answer:** That depends on where the enforcement action lands. Say you created a Claude Platform user profile (a record that identifies one end customer's traffic to Anthropic) for each company, and you send Acme's profile ID on Acme's requests and Globex's on Globex's. If Acme's requests lead to a safety restriction or ban, the action can apply to Acme's user profile rather than to your whole organization. When it does apply there, Globex's requests are unaffected. Read "can" literally: profiles make the narrower action possible, and Globex's protection holds when the action applies to Acme's profile.